A browser crash interrupts a developer who is adding Claude-written race recaps to a running club's website. His new credential had been on screen for a few seconds and he hadn't saved it. He returns to the Claude Console hoping to view it again.

He can't. The credential is a Developer API key, a secret that lets code call the Claude API, and the Console shows its full value only once. The remedy for a lost key is to create a new one.

So he opens `platform.claude.com/keys/api-keys`, clicks **Create key**, names the key and chooses its settings again. This time he copies the key as soon as it appears and stores it somewhere safe, such as a secrets manager. From there he sets it in `ANTHROPIC_API_KEY`, the environment variable that the Claude SDK and the CLI read automatically.